Claude only requests a lookup in Anthropic's inventory agent for the Claude API, and the developer's Python program carries it out. For each tool call, one expression reads the requested ID, searches a dictionary of product and supplier records, and falls back to a fixed string if nothing matches:

```python
"content": RECORDS.get(str(block.input["id"]), "Not found"),
```

A known ID such as MUG-9 returns its record, and an unknown one sends "Not found" back as the result. This expression is how the agent runs its one tool, `get_record`.